Baggage, refueling, and gate-assignment agents at an airport ground-handling company all talk to one operations MCP server. The developer worries that giving them a common credential store would make their calls indistinguishable.

With workload authorization grants in Claude Managed Agents, a request-only beta on the Claude API, one vault is enough. A `wag` credential says which server to call and says nothing about who is calling. Identity travels in the grant, the short-lived token that Anthropic signs: each agent's grant carries that agent's own ID, and each agent receives a separate access token.

In Python, the shared vault takes one call:

```python
vault = client.beta.vaults.create(display_name="Service accounts")
print(vault.id)
```

The printed ID is needed next, when the `wag` credential is added to the vault. All three agents can use it while staying distinct.